**If I have a credential's ID in Claude Managed Agents, is that enough to address it, or must I track something else as well?**

Track the vault ID too. A credential is an individual secret stored inside a vault, and a vault is the container in which Anthropic manages those secrets for you. Every credential endpoint is nested beneath its vault:

```
/v1/vaults/{vault_id}/credentials
/v1/vaults/{vault_id}/credentials/{credential_id}
```

The first path is for creating and listing credentials. The second is for getting, updating and deleting one, with `/archive` and `/mcp_oauth_validate` as sub-paths below it. The Python and TypeScript SDKs mirror the nesting as `client.beta.vaults.credentials`. All of these are beta endpoints that use the `managed-agents-2026-04-01` header.